# Code review: adding `gcpAuthRefresh` to project settings

**Change under review.** A pull request adds `.claude/settings.json` to a repository whose developers use Claude Code on Google Cloud's Agent Platform (formerly Vertex AI):

```json
{
  "gcpAuthRefresh": "gcloud auth application-default login",
  "env": {
    "ANTHROPIC_VERTEX_PROJECT_ID": "your-project-id"
  }
}
```

**What it does.** `gcpAuthRefresh` names a command for obtaining new GCP credentials. Claude Code runs it upon detecting that credentials are expired or cannot be loaded, then retries the request.

**Comment 1: file location.** In project settings, the command runs under the same workspace trust rule as hooks in settings files, and that rule includes `-p` sessions in folders you've never trusted. The setting also works in `~/.claude/settings.json`, so the author should choose the location deliberately.

**Comment 2: the command doesn't always run.** Claude Code first requests an access token with the current credentials. Working credentials mean the command is skipped. A check that takes longer than five seconds also leads to a skip, and the command then runs only after a request fails with a credential error.

**Comment 3: command choice.** Claude Code displays the command's output but has no way to send it interactive input. Browser-based flows fit, where the CLI shows a URL and the developer finishes in the browser. Authentication that isn't complete within three minutes makes the command time out.

**Comment 4: project ID.** Replace the placeholder before merging. Requests are addressed to the project in `ANTHROPIC_VERTEX_PROJECT_ID`, even if a developer's `GCLOUD_PROJECT`, `GOOGLE_CLOUD_PROJECT`, or `GOOGLE_APPLICATION_CREDENTIALS` file carries another project.